**Want CI to fail if my Claude Code plugin would be refused by Anthropic's directory. Which flag?**

Add `--profile directory` to `claude plugin validate`. It requires Claude Code v2.1.305 or later.

```bash
claude plugin validate ./my-plugin --profile directory
```

With the flag, the run fails when the checks against Anthropic's directory find a problem that would get a submission refused. The command then exits `1`, and its verdict line starts with `Validation failed (--profile directory`. Without the flag, those findings are still listed under `Plugin directory checks for`, but they affect neither the verdict nor the exit code. They come from a subset of the checks that the directory runs on a submitted plugin.